**Walkthrough: repairing the imports in a Claude Managed Agents class (Java SDK)**

Mateo's class revises a Claude Managed Agents agent and also messages a session, which is a run started from an existing agent. It fails to compile because he imported all three parameter types from `com.anthropic.models.beta.agents`. Only `AgentUpdateParams` lives there. The two types used for messaging, `EventSendParams` and `BetaManagedAgentsUserMessageEventParams`, belong to `com.anthropic.models.beta.sessions.events`.

```java
import com.anthropic.models.beta.agents.AgentUpdateParams;
import com.anthropic.models.beta.sessions.events.BetaManagedAgentsUserMessageEventParams;
import com.anthropic.models.beta.sessions.events.EventSendParams;
```

With the imports fixed, the first method compiles. It replaces the system prompt by calling `.system(...)` on the `AgentUpdateParams` builder, sets `.version(agent.version())`, and hands the built params to `update` together with the agent ID:

```java
var updatedAgent = client.beta().agents().update(agent.id(), AgentUpdateParams.builder()
    .version(agent.version())
    .system("You are a helpful coding agent. Always write tests.")
    .build());
System.out.println("New version: " + updatedAgent.version());
```

The print statement reads `updatedAgent`, the return value, since that object carries the new version. The variable `agent` still reports the number that Mateo put into the params.

His second method nests one builder in another. The inner builder holds the text through `.addTextContent(...)`, and the outer one accepts the finished message through `.addEvent(...)`:

```java
client.beta().sessions().events().send(session.id(), EventSendParams.builder()
    .addEvent(BetaManagedAgentsUserMessageEventParams.builder()
        .addTextContent("Review the auth module")
        .build())
    .build());
```

One requirement remains that the compiler cannot check. The session's event stream, opened with `client.beta().sessions().events().streamStreaming(session.id())`, has to be open before this send runs, because it delivers only the events that happen after it opens. All of these calls go through the SDK's beta namespace, `client.beta()`.